The team behind a customer-support chatbot serves Claude to retailers through Amazon Bedrock. Out of habit it sends all archives to a separate logging AWS account, and it plans to put the bucket for retained conversations there as well. Its reviewers need to read each conversation together with the instructions and tools that the bot was given.

With Enterprise Frontier Safeguards (EFS), which keeps retained prompts and responses in customer-controlled storage, that habit can cost them context. When a platform (a company serving Claude to its own customers) holds the S3 bucket itself, the bucket should be in the AWS account that makes the requests. In any other account, the platform's transcripts can leave out its system prompt and tool definitions.

So the chatbot team should create the EFS bucket in the account that carries its customers' Bedrock traffic and skip the logging account.